**I treat every `503` as "server refused, nothing happened." Fine for Linked billing refreshes?**

Only for some of them. In Claude Platform OAuth Linked billing (a Beta Service), a `503` from `auth.claude.com` counts as a refusal only when it carries both a `retry-after` header and `"type": "error"` at the top level of the body. Then nothing was revoked: wait at least as long as `retry-after` says and send the refresh token again.

A `429` also revokes nothing. Honor its `retry-after`, or back off before resending when the header is absent.

A `503` missing either mark is handled like any other `5xx`. The refresh might have worked, so send it once more right away instead of waiting.